**Sessions that lack mod protection unless the machine is managed**

A Claude Code session that uses an API key, Amazon Bedrock, Microsoft Foundry, or Google Cloud's Agent Platform has no `/login` Team or Enterprise credentials to trigger the built-in policy mod that runs before users' mods. The same applies to a long-lived `CLAUDE_CODE_OAUTH_TOKEN`, even if a Team or Enterprise login is saved on that machine. These sessions need managed settings or a `managed-mcp.json` file on the machine. Either that, or a `/login` session on a Team or Enterprise plan, is what loads the guard, `sec-default@builtin`.